**Q: New to prompting here. Should I just tell Claude to reason through everything step by step, or is there a way to decide when it's worth doing?**

That technique is chain-of-thought (CoT) prompting, in which Claude explains its thinking step by step. The evaluation answers in the Claude Cookbook guide "Retrieval augmented generation" (July 2, 2024) give two key factors for deciding when to use it. The first is whether the task requires in-depth thinking, the kind a human would need to work through. The second is the latency implication of CoT. Weigh both: in the guide's recorded run, Claude 3.5 Sonnet as judge rejected an answer that discussed latency but ignored whether the task warranted such thinking.